Restream's plugin for Claude can make shareable clips from three kinds of input: event recordings, stored videos and public video URLs. After the clips have been generated, the plugin lets a user browse through them and download them. These clip features appear in the plugin's Claude marketplace listing alongside its functions for scheduling, broadcasting and managing live streams.